The GitHub Actions integration for Claude Code runs Claude in your continuous integration (CI) pipeline. Use it for automated pull request reviews, issue triage, and scheduled maintenance. The GitLab CI/CD integration is its counterpart: it does the same thing for GitLab and is meant for CI-driven automation there.